"Can you put the problem into words?" has replaced "can you code?" as the real constraint on making software, now that the barrier to building it has come down. In that view, the limiting step is stating the problem rather than writing the program. The claim comes from the description of a Code with Claude session on the democratization of software development, with Jun Tsuji as its speaker.